**Q: I've used plenty of scanners that print a report and leave the rest to me. I assume `/aikido:scan` in the Aikido Security plugin is the same: it reports and stops?**

It goes further than reporting. In the Aikido Security plugin for Claude Code, this command scans modified or new files for security issues, applies fixes and re-scans until the code is clean:

```
/aikido:scan
```

The plugin repeats the fix-and-re-scan cycle up to three times, and it scans up to 50 files per request. Before using the command, configure your Aikido API key with `/aikido:setup your-api-key`.